**Am I right that checking the finished deck is mandatory in Anthropic's pptx skill, and that it's more than one kind of check?**

You are. The pptx skill in the anthropics/skills repository marks QA (quality assurance) as required and divides it into three parts, each also required. Content QA looks at the extracted text, file QA runs a validator on the `.pptx`, and visual QA inspects images of the rendered slides.

The skill expects the first render to have a few real issues, and it names overlaps, overflow and misalignment. It also sets a stopping point: Claude is told to find and fix those problems, re-render only the slides it changed, and stop.